`ANTHROPIC_FEDERATION_RULE_ID` and `ANTHROPIC_ORGANIZATION_ID` are read by `setup init`, along with the optional `ANTHROPIC_WORKSPACE_ID`, when it authenticates through Workload Identity Federation. They come in addition to the identity token. `setup init` is the provisioning command for MCP tunnels on Claude Platform (research preview). It derives the service account from the federation rule, which is why `ANTHROPIC_SERVICE_ACCOUNT_ID` is not required.